No change to a persisted agent note goes unrecorded in Claude Managed Agents memory stores (public beta), where each note is a text file called a memory. Create a memory and edit it twice, and three immutable snapshots exist. The set grows with every further mutation over the memory's lifetime, which supplies both an audit trail and earlier states to roll back to. Each such snapshot is called a memory version and carries an ID of the form `memver_...`.